**A colleague's design doc uses "Bedrock" and "Claude Platform on AWS" interchangeably. Should I flag that in review?**

Yes, flag it, because they are two different services. Amazon Bedrock is partner-operated, which means AWS runs the service. Claude Platform on AWS is operated by Anthropic through AWS infrastructure.

The distinction changes what the design can assume. On Bedrock, release schedules vary, the features are a subset, and model IDs carry an `anthropic.` prefix. On Claude Platform on AWS, the API surface matches the first-party Claude API with same-day parity, apart from some per-feature exceptions, and model IDs are bare strings such as `claude-opus-5-6`. Ask your colleague to name one of the two, since both the feature list and the model IDs depend on the answer.